**Review of a prompt for a Claude Opus 5 code reviewer**

A teammate submitted this system prompt for an automated pull request reviewer that runs on Claude Opus 5, keeping the effort setting that the team had used with its previous model:

```text
Review this diff. Be conservative. Only report high-severity issues.
```

**Comment 1: the wording may suppress findings.** Claude Opus 5 might take "be conservative" and "only report high-severity issues" literally and return fewer results. The better design asks for everything and moves the filtering into its own pass afterward. A revised prompt:

```text
Review this diff and report every issue you find.
```

**Comment 2: noise is a smaller worry with this model.** The restriction was presumably meant to keep false positives down. Claude Opus 5 has both high recall (it finds real bugs at a high rate on each pass) and high precision (its additional findings are mostly real problems).

**Comment 3: the effort value needs evidence.** Effort determines how much the model thinks. Since this value was inherited from an older model, please sweep the effort levels again on our own evals before merging.

**Comment 4: consider a lower level for the first pass.** The default on Claude Opus 5 is `high`, and `xhigh` is the step up for demanding coding and agentic work. Review accuracy, however, holds at lower settings. If the evals confirm quality at `low` or `medium`, we save tokens and latency on a fast pass when the pull request opens, and we can schedule a more thorough pass for later.